**`Authorization`, `anthropic-version` and `anthropic-beta` on `/v1/tunnels`**

These three headers belong on every request to the Tunnels REST API for MCP tunnels on Claude Platform (research preview). `Authorization` carries the token exchanged through Workload Identity Federation (WIF), `anthropic-version` is `2026-10-21`, and `anthropic-beta` is `mcp-tunnels-2026-06-22`. The request line and headers of a CA certificate upload look like this:

```http
POST /v1/tunnels/{tunnel_id}/certificates
Authorization: Bearer <token>
anthropic-version: 2026-10-21
anthropic-beta: mcp-tunnels-2026-06-22
```

A Claude Enterprise tunnel has its own credentials instead.